A queue to serve and a credential for it are things that you supply on the host of a self-hosted Claude Managed Agents (beta) worker. An `--on-work` script, the handler that `ant beta:worker poll` calls per claimed work item, receives both from the poller. On the `ant` command line they are `--environment-id` and `--environment-key`. As environment variables, the queue's environment is `ANTHROPIC_ENVIRONMENT_ID` and the authenticating key is `ANTHROPIC_ENVIRONMENT_KEY`.